**Finding a compact API list for Zoom meetings in a React Native app**

Priya builds a tutoring app for phones and wants students to enter Zoom lessons without leaving it. She needs a short list of what the mobile package accepts and exposes, and she would rather not read an entire documentation tree to get it.

The Zoom plugin has that list. It is a partner-built Claude plugin in Anthropic's knowledge-work-plugins GitHub repository, made for planning, building and debugging Zoom integrations. It includes a file titled "Wrapper API Reference (React Native package)" for the Zoom Meeting SDK, at `partner-built/zoom-plugin/skills/meeting-sdk/react-native/references/wrapper-api.md`.

The reference has four parts: the init config passed to `initSDK`, the wrapper's methods with their return types, highlights of the join config, and highlights of the start config. Priya can check her setup, join and start code against those four lists.